The key ARN is the required way to name the KMS key in the default encryption settings of an Amazon S3 bucket used for customer-owned storage, the Enterprise Frontier Safeguards (beta) feature that holds Sealed Safety Data in your cloud account. The setup file from the Claude Console already names the key this way; with your own tooling, you set it yourself. **Test setup**, the Console's check of your setup, fails if the key is named by an alias name, an alias ARN, or a bare key ID.